# Questions and Answers: Events and Feature Clients in the Zoom Video SDK for Web

These answers draw on the singleton hierarchy guide in the Zoom plugin's video-sdk skill, kept in Anthropic's knowledge-work-plugins repository. The name `client` refers to the SDK's `VideoClient`.

**How does an app subscribe to events?**
Every event goes through `client.on()`, which takes an event name and a callback that receives a payload, for example `client.on('connection-change', (payload) => { ... })`.

**Is that how the Windows SDK works?**
No. According to the guide, Windows delivers events through delegate callbacks, reaches features through helpers like `getVideoHelper()`, and renders with the Canvas API or Raw Data Pipe. The Web SDK uses `client.on('event', handler)`, reaches features through the Stream and clients (`getMediaStream()`, `getChatClient()`), and renders with `attachVideo()`, whose return value is a VideoPlayer.

**Which events cover the session and video?**
For the session, the names are `connection-change`, `user-added`, `user-removed` and `user-updated`. For video, they are `peer-video-state-change`, `video-active-change` and `video-capturing-change`.

**Which cover audio and sharing?**
Audio has `current-audio-change`, `active-speaker` and `host-ask-unmute-audio`. Sharing has `active-share-change`, `peer-share-state-change` and `passively-stop-share`.

**How do chat, recording and transcription pair actions with events?**
Each action runs on a feature client, an object devoted to one feature. Chat is sent with `client.getChatClient().send(message)`, and its event is `chat-on-message`. Recording begins with `client.getRecordingClient().startCloudRecording()`, and its event is `recording-change`. Transcription begins with `client.getLiveTranscriptionClient().startLiveTranscription()`, and its event is `caption-message`.

**How is a command sent?**
Commands use their own client: `client.getCommandClient().send(text)`.